A 400 error from the Claude API can mean that the configuration fails a model's data retention requirements. Anyone on a cloud platform, or with a zero data retention (ZDR) arrangement, should review those model-specific requirements before sending requests. Claude Sonnet 5.6, Haiku 5.5, Opus 5.5, Sonnet 5.5 and Haiku 4.5 don't require 30-day retention. Two models in that lineup do, although some organizations qualify to run them under ZDR instead: Claude Opus 5.6 and Claude Fable 5.2.